`session.thread_terminated` is a Claude Managed Agents webhook (beta) that reports the end of a multiagent thread, either because the thread was archived or because it exhausted its retries. It fires for child threads only. The end of the primary thread, including the case where the whole session is archived, surfaces only as `session.status_terminated`.